The ClickUp connector for Claude manages both lists and folders in a ClickUp workspace. Its list tools are `clickup_create_list`, `clickup_create_list_in_folder`, `clickup_get_list` and `clickup_update_list`. Its folder tools are `clickup_create_folder`, `clickup_get_folder` and `clickup_update_folder`. Each group covers creating, getting and updating, and lists have an additional tool for creating a list inside a folder.